If Claude opens with a reminder that this time was set aside, along with a "Continue" option, the user can select "Continue" to go ahead or leave and return later. Access is not blocked. The reminder appears because the current time falls inside the user's quiet hours, the optional windows that Free, Pro, Max, and Ultra users can define while the feature is in beta.